**Skip for now** is the last click for a confidential client on the Claude Console form that creates an app for signing in with Claude (beta). It follows **Continue** and leaves client authentication for a later step. A public client ends the form with **Create** instead. Afterward, the new app's page shows the client ID, which is public. The **Appearance** tab takes the homepage (click **Save changes**) and then the logo upload.